**We're writing a "no manual changes" policy for our Anthropic organization. Can every change go through Terraform?**

Leave room for exceptions. On the Claude API, the Anthropic Terraform provider manages organization resources such as workspaces, service accounts, federation issuers and federation rules with a credential that has the `org:admin` scope. Certain changes still have to be made in the Claude Console, even when your credential has that scope.

One example is managing a federation rule that itself grants `org:admin`. Your policy should therefore name the Claude Console as the place for that rule. It's an example rather than the only case, so check the permissions and constraints list in Anthropic's documentation for the others.